A recruiting platform uses an agent to schedule interviews. Some runs stop partway, and the developer needs to separate the ones that are stuck until someone responds from the ones that stopped for another reason. For the stuck ones, she needs to know exactly what to respond to.

In Claude Managed Agents (beta), a session that goes idle has a `session.status_idle` event, and two fields on it answer her questions:

- `stop_reason.type`: when the value is `requires_action`, the session is waiting on her.
- `stop_reason.event_ids`: this lists the events that the session is waiting on.

Her code fetches the latest `session.status_idle` event and checks whether `stop_reason.type` equals `requires_action`. If it does, the code takes the IDs in `stop_reason.event_ids` and puts those events in front of a recruiter, so the right calls get answered.